**Q: Which telemetry, tool and folder settings follow a Claude Desktop user onto an SSH host?**

In a Claude Desktop SSH remote session, where Claude Code runs on the remote host, these managed settings reach the host:

* **Telemetry**: `disableEssentialTelemetry` and `disableNonessentialTelemetry`.
* **Tools and permission modes**: `disabledBuiltinTools`, `builtinToolPolicy`, `autoModeEnabled` and `disableBypassPermissionsMode`.
* **Files and folders**: `allowedWorkspaceFolders` and `blockReadsOutsideWorkingDirectories`.

The two file and folder settings are evaluated on the host, not on the user's device, so write them with the host's folders in mind. If the host has its own Claude Code managed settings, those take precedence over the policy that Claude Desktop applies.